**Three ways to see Claude API usage, from least to most effort**

A Claude Console organization can view its usage and cost by reading Console pages, by connecting a partner platform, or by calling an API.

*Reading the Console* takes no setup beyond signing in. Usage appears at `platform.claude.com/spending/api-usage`, and cost appears at `platform.claude.com/spending/cost`.

*Connecting a partner* adds dashboards, alerting and analytics with no custom code. Ready-to-use integrations exist for CloudZero, Datadog, Grafana Cloud, Harness, Honeycomb, Tempo and Vantage.

*Calling an API* suits questions that need the data in a program. The legacy Usage and Cost API exposes history similar to the two Console pages, in granular form, for analysis deeper than the Console offers. Engineers use it to get precise token counts and usage patterns rather than depending only on the counts in individual responses, to monitor product performance and test whether a system change improved it, to set up alerting, and to tune prompt caching or particular prompts so that allocated rate limit capacity is used efficiently. This request, for instance, breaks daily usage down by model:

```bash
curl "https://api.anthropic.com/v1/organizations/usage_report/messages?\
starting_at=2025-01-01T00:00:00Z&\
ending_at=2025-01-08T00:00:00Z&\
group_by[]=model&\
bucket_width=1d" \
  -H "anthropic-version: 2026-10-21" \
  -H "x-api-key: $ANTHROPIC_ADMIN_KEY"
```

That endpoint and `/v1/organizations/cost_report` remain supported for Claude Console organizations. A team starting from nothing should choose the Usage and Cost Analytics API, currently in beta, for its larger set of grouping and filtering dimensions. A team already on the legacy endpoints can follow the documented migration when it moves.